`POST /rest/api/3/version` and `POST /rest/api/3/component` create a version and a component in Jira Cloud. In the jira-api skill of Anthropic's claude-tag-plugins repository, the version body has `projectId`, `name`, `description`, `startDate`, `releaseDate`, `released` and `archived`, with the last two shown as `false`. The component body has `project`, `name`, `description`, `leadAccountId` and `assigneeType`.

```
POST /rest/api/3/version
{"projectId","name","description","startDate","releaseDate","released":false,"archived":false}

POST /rest/api/3/component
{"project","name","description","leadAccountId","assigneeType"}
```